**Nobody tracked our workspace changes. Where do I get a list of what has Access Transparency on?**

Ask your Anthropic account team. They can tell you which of your organizations and workspaces have Access Transparency, the feature that records Anthropic personnel access to the data it covers and that can't be turned off once on.

One detail matters if your company offers Enterprise Frontier Safeguards (EFS, in beta) to its customers, which takes Anthropic's approval. Different Access Transparency rules then apply, but only in the organization that carries those customers' traffic. This holds whether you use Claude Platform, Claude Platform on AWS, or Claude Models on Google Cloud (Anthropic managed).